A contractor reviews the test suite for a warehouse-inventory assistant that calls the Claude API. She notices that one product category dominates the cases and drafts a report titled "Defects: must fix."

The finding is useful, but the framing should change. She has performed an eval audit, a soundness check on a scored test set. Its checks are written as direct instructions, yet the report to the person who owns the eval is best given as observations and suggestions. The eval's author almost always has context that justifies choices an outsider would flag; in this warehouse, that category might simply be most of the work. She rewrites the item to state the imbalance that she measured, suggests a possible rebalancing, and asks the author whether the skew was deliberate.